Startups often move quickly with lean teams in which each person wears many hats. According to Anthropic's November 2026 guide for startups, that way of working is in many ways a good fit for a product where Claude joins, as @Claude, the Slack channel that holds the team's context, connectors are added, and teammates hand out and steer tasks as a group. The product is Claude Tag.